Anthropic can better understand usage patterns when an integration identifies itself in its requests. A developer building a tool that calls the Claude Code Analytics API at `/v1/organizations/usage_report/claude_code` does this by sending a value like `YourApp/1.0.0 (https://example.com)`, which belongs in the `User-Agent` header:

```text
User-Agent: YourApp/1.0.0 (https://example.com)
```